**How simple a first prompt can be**

"What should this person eat?", followed by an athlete's height, weight, goal and dietary restrictions, is the whole of the first prompt in the meal plan exercise of Claude Academy's "Claude with Amazon Bedrock" course. The simplicity is deliberate. The course's advice is to begin prompt engineering with a simple, naive prompt, because evaluating it establishes the baseline that later versions improve on.